**Agent limits of a Claude Code dynamic workflow**

A dynamic workflow in Claude Code (v2.1.154 or later) is a JavaScript script that spawns subagents in the background, and it has two numeric limits. Up to 16 agents run concurrently, with fewer on machines that have limited CPU cores. A single run can spawn at most 1,000 agents in total. When the script plans more work than the concurrency limit allows, the extra work is queued until a slot frees up.